Short care-label explanations in a laundry service app need little deliberation, and the developer wonders how small Claude's reasoning can get at the cheap end. Effort, which sets how many tokens Claude spends on a response, is passed as `output_config={"effort": "low"}` or `output_config={"effort": "medium"}` in the Anthropic Python SDK's `client.messages.create`. Anthropic measured both levels over three runs on Claude Opus 5.5, using a prompt that asked for an architecture recommendation in under 200 words. At `low`, Claude Opus 5.5 used 14–16 thinking tokens and 468–495 output tokens. At `medium`, it used 77–97 thinking tokens and 540–569 output tokens. Thinking was a small amount at both levels. Those ranges belong to that prompt and that model, so the developer should send real care-label questions at each level, compare the counts, and check that the answers hold up.